Where the proxy settings of a Claude Enterprise MCP tunnel stack live depends on the deployment method. With Docker Compose, edit `config/mcp-proxy.yaml`, and with Helm, nest the same `mcp-proxy` fields under `gateway.config` in `values.yaml`. Getting a certificate authority (CA) bundle into the proxy's container also differs. Docker Compose users bind mount it read-only on the `mcp-proxy` service, while Helm users declare it through `gateway.extraVolumes` and `gateway.extraVolumeMounts`.